**An error arrived, but was a run ever created?**

A client of Claude Managed Agents (beta) handling workflow failures should expect two shapes from limits that aren't documented. In one, the error has no run behind it, because the server found the excess at the start and declined to begin. In the other, a run is under way when it goes over, and it may subsequently finish with `unknown_error`. Both cases are signaled to the client by the same event type, `workflow_run.error`.